**Does the Code Modernization plugin work through set stages, or does it just improvise?**

It follows a structured workflow. The Claude marketplace listing for Code Modernization, a plugin for modernizing legacy codebases, names six stages: assess / map / extract-rules / reimagine / transform / harden. The workflow therefore opens with assess and closes with harden, and has map, extract-rules, reimagine and transform in between, in that order. Alongside these stages, the plugin uses specialist review agents. The listing gives COBOL, legacy Java/C++ and monolith web apps as examples of the codebases it modernizes this way.